**I'm hiring my first employee and the job-post-builder skill in the Small Business plugin gave me an offer letter that looks finished. Can I just send it, since Anthropic already wrote the legal wording?**

No. The offer letter template in the job-post-builder skill says it must be reviewed by qualified legal counsel before use. It carries this warning at the top and repeats it after the signature block: "This template requires legal review before use in any employment context." The reason given is that employment law varies by jurisdiction, and the closing note names compensation ranges, equity terms and at-will provisions as terms that differ from place to place. Anthropic's Small Business plugin as a whole also states that it does not provide financial, tax, legal or HR advice.